**Where a cloud session's scheduling and repository tools come from**

Inside a Claude Code cloud session, Claude can set up a cloud scheduled task, launch another cloud session and steer it, attach an additional repository, or follow activity on a pull request. A platform engineer running a self-hosted environment (public beta, Team and Enterprise plans) may see these tools without having added any server for them. They come from an MCP server that Anthropic's control plane supplies to cloud sessions itself, and the name of that server is Claude Code Remote.